**Strandedness or replicate: the fourth samplesheet column**

An ATAC-seq run with nf-core atacseq lists its samples in a CSV whose last column is `replicate`:

```csv
sample,fastq_1,fastq_2,replicate
CONTROL,/abs/path/ctrl_R1.fq.gz,/abs/path/ctrl_R2.fq.gz,1
```

An RNA-seq run with nf-core rnaseq uses `strandedness` in that position, shown here with the value `auto`:

```csv
sample,fastq_1,fastq_2,strandedness
SAMPLE1,/abs/path/R1.fq.gz,/abs/path/R2.fq.gz,auto
```

The sample rows point to their FASTQ files by absolute path. These layouts are the ones given by `nextflow-development`, a skill in the Bio-Research plugin of Anthropic's knowledge-work-plugins repository.